# Glossary: identifiers on an Access Transparency event

Several fields of an `anthropic_access` activity point at something. The activity is the entry that the Compliance API Activity Feed receives when Anthropic personnel view covered content.

**`id`**: The unique identifier of the activity itself.

**`organization_id`**: The organization that owns the content, as a tagged ID beginning with `org_`.

**`organization_uuid`**: That same organization in UUID format, for example `5b236db4-3fb4-4bf3-a560-b5e266038a15`.

**`workspace_id`**: The workspace that the content belongs to, as a string or null.

**`workspace_uuid`**: The owning workspace in UUID format, present when the access was scoped to a workspace and absent otherwise. It is not among the leaf fields of the transparency log, which means that an inclusion proof does not cover it.

**`transparency_log_leaf_index`**: An integer giving the event's position in the organization's transparency log. Positions are zero-based, so `41` denotes the forty-second. An event without a leaf carries no such field.

**`user_profile_id`**: A tagged ID beginning with `uprof_`, included only if the content was created under a user profile.

**Transparency log (beta)**: An append-only, signed record that an organization can verify independently of Anthropic's serving systems. Events recorded after the log is created are committed to it.

**Employee identifier**: There is none. `actor` is fixed at `{ "type": "anthropic_actor", "email_address": null }`, and the closest attribution is the team in `accessor_department`, such as `Safeguards`.